**From pixel size to Zoom Video SDK resolution constant**

Five fixed sizes are available when subscribing to video with the Zoom Video SDK on Windows. For 1920x1080 the constant is `ZoomVideoSDKResolution_1080P`, for 1280x720 it is `ZoomVideoSDKResolution_720P`, for 640x360 `ZoomVideoSDKResolution_360P`, for 320x180 `ZoomVideoSDKResolution_180P`, and for 160x90 `ZoomVideoSDKResolution_90P`. Leaving the decision to the SDK is what the partner-built Zoom plugin in Anthropic's knowledge-work-plugins GitHub repository recommends, and the constant for that is `ZoomVideoSDKResolution_Auto`, passed as the third argument here:

```cpp
canvas->subscribeWithView(hwnd, ZoomVideoSDKVideoAspect_PanAndScan, ZoomVideoSDKResolution_Auto);
```